The template in Anthropic's clinical-trial-protocol skill lists, under "Publication and Data Sharing Policy," what a study must comply with. The list names the NIH Public Access Policy, the NIH Policy on the Dissemination of NIH-Funded Clinical Trial Information, the Food and Drug Administration Amendments Act of 2007 (FDAAA), and the Clinical Trials Registration and Results Information Submission rule. It continues with the NIH Data Sharing Policy (if applicable), the NIH Genomic Data Sharing Policy (if applicable), the NIH Data Sharing Policy and Implementation Guidance, and any other relevant policies, such as those specific to an NIH Institute or Center (IC).